# Code review: a cached Message Batch in Python

**Change under review:** a Python SDK script that submits two questions about Pride and Prejudice to `claude-opus-5-6` through the Message Batches API, which processes Messages requests asynchronously.

```python
import anthropic
from anthropic.types.message_create_params import MessageCreateParamsNonStreaming
from anthropic.types.messages.batch_create_params import Request

client = anthropic.Anthropic()
intro = {"type": "text", "text": "You analyze literary works.\n"}
book = "<the entire contents of Pride and Prejudice>"

message_batch = client.messages.batches.create(
    requests=[
        Request(
            custom_id="themes",
            params=MessageCreateParamsNonStreaming(
                model="claude-opus-5-6",
                max_tokens=1024,
                system=[intro, {"type": "text", "text": book,
                                "cache_control": {"type": "ephemeral"}}],
                messages=[{"role": "user", "content": "Analyze the major themes."}],
            ),
        ),
        Request(
            custom_id="summary",
            params=MessageCreateParamsNonStreaming(
                model="claude-opus-5-6",
                max_tokens=1024,
                system=[intro, {"type": "text", "text": book}],
                messages=[{"role": "user", "content": "Write a summary."}],
            ),
        ),
    ]
)
```

**Imports and shape: approved.** `Request` comes from `anthropic.types.messages.batch_create_params`, and `MessageCreateParamsNonStreaming` comes from `anthropic.types.message_create_params`. Each `Request` pairs a `custom_id` with its `params`.

**Missing marker: please fix.** Prompt caching relies on `cache_control` to mark reusable content, and the `summary` request sends the book without it. Cache hits in a batch are most likely when every request includes identical `cache_control` blocks. Define the `system` list once and pass `system=shared_system` in both requests:

```python
shared_system = [
    intro,
    {"type": "text", "text": book, "cache_control": {"type": "ephemeral"}},
]
```

After that fix, only `custom_id` and the user message differ. Keeping the large book text common to both requests also meets the goal of sharing as much cached content as possible.

**Pull request description: please reword.** It claims that every request after the first will hit the cache. The Message Batches API runs requests asynchronously and concurrently, so hits are best-effort. Users typically see rates between 30 percent and 98 percent, depending on traffic patterns, and the description should present the fix as improving the odds.